**Setting plugin policy for an organization**

An organization that uses Claude Code may want to decide which plugin catalogs (marketplaces) are permitted, which are blocked, and which plugins get installed regardless of individual choice. It may also want to switch off session-only plugin loading. Claude Code supports each of these: allowlisting marketplaces, blocking marketplaces, force-installing plugins, and disabling session-only loading. The mechanism for all of them is managed settings.